The Framer plugin, according to its Claude marketplace listing, handles four kinds of work on a Framer website. It can create pages using the site's existing styles and components, adjust layouts, update copy (the written text of the site), and manage CMS collections. A user asks for this work by describing it in a chat with Claude.